**I keep seeing "client-side" and "server-side" tools mentioned for the Claude API. As the person paying the invoice, does the difference matter to me?**

It can. A request that uses client-side tools is priced the same as any other Claude API request. You pay for the input tokens sent to the model, including what is in the `tools` parameter, and for the output tokens generated.

Server-side tools have those same token costs and can add a usage-based charge on top. Web search is an example: it is charged per search performed, at $10 USD per 1,000 searches on the Claude API. Not every server-side tool adds a fee, though. Web fetch has no charge beyond standard token costs, so look up each server-side tool individually when you budget.